**How to set the effort level of a Managed Agents agent on Amazon Bedrock**

Effort is how hard Claude works on each inference call. In the Anthropic Terraform provider's `anthropic_beta_bedrock_agent` resource, you control it through `effort`, the only optional attribute of the `model` block.

1. Start with the model's `id`, which the block requires. It is an inference profile ID, for example `us.anthropic.claude-sonnet-5-5`. Leave `inference_geo` and `speed` out of the block, because both are read-only.

2. Pick a level. The schema offers five nested attributes under `effort`: `low`, `medium`, `high`, `xhigh` and `max`.

3. Write the level as an empty object. None of the five attributes has fields of its own, so the attribute's name carries the choice:

```terraform
model = {
  id     = "us.anthropic.claude-sonnet-5-5"
  effort = { high = {} }
}
```

4. Decide whether you need `effort` at all. An agent defined without it gets the model's default level, if the model has one:

```terraform
model = { id = "us.anthropic.claude-sonnet-5-5" }
```

5. Take care when you remove `effort` from an agent that already has a level stored. An agent update that omits `effort` and sends the stored model ID keeps the stored level, as long as the model still accepts that level. If the agent above was saved with `high` and the next update sends the same `id` with no `effort`, the agent stays at `high` under that condition. To move the agent to a different level, name the new level explicitly, such as `effort = { medium = {} }`.